Claude Science is an Anthropic product, now in public beta, that Anthropic presents as a research partner for rigorous science. It runs analyses, searches databases and traces every step of the work from data wrangling to publication. Claude Science is not a new model. It runs on the Claude models that a user's plan already includes, and it adds scientific skills and tools along with connections to databases and computing resources.